**`bootstrapUrl` in Claude Desktop**

`bootstrapUrl` is the key that connects Claude Desktop to a Claude apps gateway. It belongs in Claude Desktop's own managed configuration, and its value is `<listen.public_url>/user/bootstrap`, where `listen.public_url` is the public URL set in the gateway's `gateway.yaml`. For a gateway whose public URL is `https://claude-gateway.internal.example.com`, the value is:

```text
https://claude-gateway.internal.example.com/user/bootstrap
```

A second step happens on the gateway: users are opted in by adding a `desktop` key to the policy that applies to them.